**I'm paging through a list asynchronously with the Anthropic Java SDK. How do I handle each item, know when it's all done, and bail out partway if I find what I want?**

Use the shared `AutoPagerAsync` type, whose usage changed in anthropic-sdk-java 2.0.0 (2025-05-22). The returned object gives you three calls that match your three needs. Call `.subscribe(...)` on it to be called back for each page item. Call `onCompleteFuture()` to get a future that completes when all items have been processed. Call `.close()` to stop auto-paginating early, for example once you have found the item you were looking for. This was a breaking change, so async pagination code written for 1.x versions needs to move to these calls.